**Discontinued ops, equity method investees, segments: how does the finance plugin's financial-statements skill handle each?**

All three appear among the six reclassifications listed in the skill, which is part of Anthropic's knowledge-work-plugins GitHub repository. For discontinued operations, the results are reclassified to a separate line item, and the skill's income statement notes add that they are presented net of tax. Equity method adjustments record the share of investee income or loss for equity method investments. Segment reclassifications ensure that transactions are properly classified by operating segment. These are items four, five and six, coming after current/non-current reclassification, contra account netting and intercompany elimination.